**Questions about how far sec-default's environment pins go**

sec-default is the security mod that ships inside Claude Code for organizations. It pins certain environment variables, which means it refuses a person's installed plugin that tries to set or unset them with `$.env.set`. Ten of the pinned names can load code into a child process that the engine starts.

*Can a plugin write a pinned variable early, during loading?*
A person's `plugin.register` hook is refused a pinned variable at load just as at any later time. Between the first admission and the moment the set of plugins serves, each operation a plugin makes is raised through the plugins admitted so far, and sec-default comes first among them.

*Does each code-loading variable affect every child?*
The sec-default README says each reaches only some. A bash that is not interactive is reached by `BASH_ENV`, while `ENV` applies to an interactive shell in sh mode. `NODE_OPTIONS` matters to a Node child. The `DYLD_` names are dropped by macOS when the binary is protected.

*Does pinning the ten stop a hostile plugin?*
It does not, and the README calls the pin "a list, not a boundary." Its job is to keep the organization's hook commands and tools from being re-pointed by accident or by a careless plugin. A person's plugin can still start a process as the person by other roads, and `PATH` and the home variables steer a child too.

*What can an organization do about a variable its hooks rely on?*
It can set the variable in the `env` of its managed settings, after which sec-default refuses a person's plugin that sets or unsets it.